**Briefing: Spending Context Carefully in Skills**

**Subject.** This briefing covers the guidance on conciseness in the skill-creator skill, part of Anthropic's financial-services repository. Skills are packages, built around a SKILL.md file, that extend Claude's capabilities.

**Premise.** Under the heading "Concise is Key," the guide states that "The context window is a public good." A skill is one occupant among several. The system prompt, the conversation history, other skills' metadata and the user's actual request all need the same space.

**Starting assumption.** Authors are told to begin from the view that Claude is already very smart, and to supply only context that Claude does not already have. Two challenges are applied to each piece of information: "Does Claude really need this explanation?" and "Does this paragraph justify its token cost?" Concise examples are favored over verbose explanations.

**Where detail goes.** Documentation that Claude should consult during its work belongs in the `references/` folder. Database schemas, API documentation, domain knowledge, company policies and detailed workflow guides are the listed use cases. Because a reference file loads only when Claude determines that it is needed, SKILL.md stays lean. When such files are large, meaning more than 10k words, SKILL.md should include grep search patterns.

**No duplication.** A given piece of information should live in SKILL.md or in a references file, not in both. References are the preferred home for detail unless it is truly core to the skill. SKILL.md retains only essential procedural instructions and workflow guidance, and the relocated schemas, examples and reference material remain discoverable without hogging the context window.